A farm-equipment dealer is building a parts-lookup assistant. Its engineer will create a new workspace, register the company's encryption key, and attach it, but his custom IAM policy so far covers only storage.

Adding cloud resources and turning on Enterprise Frontier Safeguards (EFS), in beta on Claude Platform on AWS, also require these IAM actions: `AssumeConsole`, `CreateWorkspace`, `ListWorkspaces`, `GetWorkspace`, `UpdateWorkspace`, `RegisterKey`, `ListKeys`, and `GetKey`. The "IAM actions for Claude Platform on AWS" page lists all eight.

Attaching a customer-managed key, which is a key you create in AWS KMS and register with Anthropic, additionally requires the KMS permissions for that key. The engineer therefore needs both the eight actions and those KMS permissions. The key is optional for EFS, and attaching one to a workspace is permanent.